**Getting stack traces or one event from a Sentry issue**

To fetch just one event from a Sentry issue, request its latest, oldest or recommended event by ending the issue URL in `events/latest/`, `events/oldest/` or `events/recommended/`. For a list with stack traces included, add `full=true`; for pseudo-random order, add `sample=true`. The list also accepts `query`, `environment`, `statsPeriod`, `cursor` and `per_page`. The `sentry-api` skill in Anthropic's claude-tag-plugins repository describes this as the issue events endpoint in its reference:

```
GET /api/0/organizations/{org}/issues/{issue_id}/events/?full=true
GET /api/0/organizations/{org}/issues/{issue_id}/events/latest/
```